Every few minutes, a greenhouse-monitoring agent calls a tool that returns a long table of sensor readings. By afternoon the conversation is mostly stale tables. The developer does not want a prose recap of this morning's humidity numbers. The old readings should simply go away according to a rule.

Context editing in the Claude API is the feature for this. It clears old tool results or old thinking blocks by rule instead of summarizing them.

Compaction, the other tool for long conversations, works differently: it replaces older turns with a summary that Claude writes on the server, and both of its kinds (on demand and at a token threshold) are in beta. Compaction suits history whose substance later turns still need in condensed form. For outdated sensor output that only needs clearing, the developer should use context editing rather than compaction.